Claude Code Setup, a plugin that recommends Claude Code automations, surfaces the top 1-2 highest-value recommendations in each category after analyzing a codebase. Its categories are MCP servers, skills, hooks, subagents and slash commands. A user who asks about a specific type, for example with "what MCP servers should I use?", gets an expanded list of 3-5 options.